# Decision Guide: Matching a Zoom CoBrowse SDK Symptom to Its Fix

This guide follows the recommendations in "Common Issues", the troubleshooting file of the Zoom plugin's cobrowse-sdk skill. The Zoom plugin is a partner-built plugin for Claude.

**Does the UI show two different PINs?** When one PIN comes from the backend or session record and another from the SDK event, and the agent sees `Pin not found` or `Cobrowse code not found`, the integration has what the file names the most common mistake: two PIN values. The PIN from `session.on("pincode_updated")` is the authoritative one.

**Does the Zoom-hosted agent desk report `30308`?** That code accompanies the message `Cobrowse code not found` and indicates that the pincode is not found. Ask next whether the app restarts or relies on in-memory state. If it does, one of the listed fixes is to persist the session/PIN mapping or to avoid strict local PIN gating for desk launch.

**Did a quickstart break after being moved to plain HTML/Express?** The quickstarts assume Vite or a modern build pipeline. Since script order matters, load the SDK exactly as the official snippet expects. Then choose between adding a bundler and removing bundler-only patterns such as ESM imports and `import.meta`.

**Is an official documentation link stale or returning 404?** For reading material, prefer the curated files under `references/`, which are meant to remain stable even if external URLs drift. For working code, take the official sample repos that the skill references as a starting point and adapt them to your stack.